**Why a Claude Code session shows no repository in telemetry**

Repository labels can be missing from a Claude Code session's OpenTelemetry data even after `OTEL_METRICS_INCLUDE_REPOSITORY=true` is set on v2.1.269 or later. This happens when no remote named `origin` exists, when that remote doesn't have the shape of a URL, or when the home directory is the sole repository around the session. Where labels do appear, they are in lowercase and contain none of the remote URL's credentials, fragments, or query strings. These labels are the `vcs.*` attributes, such as `vcs.repository.name`.